**`BetaBrowserScrollInput`**

`BetaBrowserScrollInput` is the input object of the `scroll` action in the browser toolset of the Claude platform's beta Messages API. It has two required fields, `scroll_direction` and `target`, and two optional ones, `scroll_amount` and `tab_id`. The `scroll_direction` field takes one of four strings: `"up"`, `"down"`, `"left"` or `"right"`. A minimal input sets only the required pair:

```json
{
  "scroll_direction": "up",
  "target": {"type": "coordinate", "x": 200, "y": 150}
}
```